**Q: People on my team have plugins on their claude.ai accounts. How do I keep those out of Claude Code in the terminal?**

Use `syncClaudeAiPlugins`. It is the setting with which an administrator, through Claude Code's managed settings, stops plugins from members' claude.ai accounts from loading in terminal sessions.

That key addresses one origin of plugins, the members' claude.ai accounts. Other routes have their own managed controls: marketplace sources (the catalogs plugins are installed from) can be allowlisted or blocklisted, and the `--plugin-dir` and `--plugin-url` flags and the `CLAUDE_CODE_PLUGIN_DIRS` variable can be turned off.